Sorting through applications for a front-desk job, a veterinary clinic manager notices that one resume explains a gap in work history with an illness. He wonders whether that remark will end up in the candidate's score or in the notes Claude writes. Under Anthropic's small-business plugin it does not. The plugin's shared personal-data file, small-business/shared/personal-data.md, says that medical, disability, leave-reason and protected-class details seen in a resume, a time-off request or a ticket are not carried into any score, note or output. It also says that the fair-screening rules of the plugin's `hiring-screener` skill apply. The same handling covers an employee's stated reason on a time-off request and a health detail mentioned in a support ticket.